**Rolling the Claude apps gateway back below v2.1.314**

Downgrading to a Claude apps gateway older than v2.1.314 takes some cleanup in `gateway.yaml` first if any upstream is limited to teams with `groups`. Remove those upstreams entirely; stripping only their `groups` key lets all developers reach them. Also clear every `upstream_model` key and pricing override that refers to them, and make sure one or more upstreams remain. A leftover reference to a removed upstream prevents startup, and the gateway reports `references unknown upstream`.